**Q: My Zoom Video SDK React Native build is acting up and I honestly don't know where to begin. Does the Zoom plugin's skill have anything for debugging?**

It does. The `zoom-video-sdk-react-native` skill in anthropics/knowledge-work-plugins includes a `RUNBOOK.md` under its Operations heading, described as a "5-minute preflight and debugging checklist".

Beyond the runbook, the skill's documentation index has three troubleshooting pages:

- Common Issues, at `troubleshooting/common-issues.md`
- Version Drift, at `troubleshooting/version-drift.md`
- Deprecated and Contradictions, at `troubleshooting/deprecated-and-contradictions.md`

The last of these appears twice in the skill, once under Troubleshooting and once in its main References list next to the Module Map and Official Sources pages.